**Is incremental text streaming for agents generally available yet?**

*We want to show Claude Managed Agents responses as they're generated. Is there a model where this is out of beta, and does it need a special header of its own?*

The feature is called event deltas, and it is in beta on every model. Choosing a different supported model, such as `claude-opus-5-6` or `claude-sonnet-5-6`, does not change that status. The required beta header is `managed-agents-2026-04-01`. Beta headers give access to experimental features before those become part of the standard API. The header alone doesn't turn previews on, though. Each stream connection also has to opt in through the `event_deltas[]` query parameter, with `agent.message`, `agent.thinking` or both as values.